A developer at a newsletter company keeps a summarizing agent as a Markdown file in the team's repository. She has just created it on the Claude API with the `ant` CLI:

```bash
ant apply agents/summarizer.md
```

The output reports the agent as `created`, with the ID `agent_011CYm1BLqPXpQRk5khsSXrs`, and she wonders how to get it working on this week's articles.

What she needs next is a Claude Managed Agents session. `ant apply` (CLI version 1.30.0 or later) creates and updates resources from files, and an agent applied this way is run by starting a session. She can start one from the `ant` CLI or from an SDK, so both a terminal trial and her publishing application have a route. If she loses track of the agent's ID, `claude-lock.json` has it: that lockfile records the ID of the resource each file created.